An API gateway engineer is writing rules for MCP traffic and drafts a second set, guessing that encoded tool parameters arrive under a different header name than plain ones.

Under SEP-2243, the MCP proposal on HTTP headers for the Streamable HTTP transport (created 2026-02-04, now Final), one set is enough. The proposal considered a separate header name for encoded values, such as `Mcp-ParamEncoded-{Name}`, and rejected it. That option would remove in-band ambiguity, since the name itself would announce the encoding. It would also double the header namespace, force intermediaries to check two header names per parameter, and need a conflict rule when both are present.

The engineer matches only `Mcp-Param-{Name}`, the header that mirrors a tool parameter, and checks for the `=?base64?{value}?=` wrapper that marks Base64-encoded values. Protocol changes after finalization appear in the current MCP specification and its changelog.